To list the batched Claude API requests that need editing before resubmission, look for validation errors among the failures. With the Message Batches API (asynchronous processing of Messages API requests) and the Anthropic Python SDK, those are the `"errored"` results whose error type equals `"invalid_request_error"`. The object carrying that type sits two `error` levels deep, at `result.result.error.error`.

```python
needs_fix = [
    result.custom_id
    for result in client.messages.batches.results(message_batch.id)
    if result.result.type == "errored"
    and result.result.error.error.type == "invalid_request_error"
]
```